While reviewing a junior colleague's pull request, Tomás sees that the Zoom Phone URL paths were copied out of a sample workflow. He wants to tell the colleague where path names ought to come from.

The Zoom plugin, a partner-built Claude plugin in anthropics/knowledge-work-plugins, separates the two jobs inside its rest-api skill. The Phone reference, `skills/rest-api/references/phone.md`, is for endpoint discovery and inventory. The skill's `examples/` folder, written in the reference as `../examples/`, is for orchestration patterns, and the reference says not to treat it as the canonical source of path names. The reference's paths are generated from the official Zoom API Hub `paths` object.

Tomás asks his colleague to keep the example's pattern and confirm every method and path against `phone.md`.